**Q: My worry with AI research help is that I can't check where a claim came from. Does anything in Claude fix that for scientific papers?**

The Scholar Gateway connector by Wiley, currently in Beta, addresses this. With it connected, Claude can give responses grounded in peer-reviewed sources. Those responses come with verifiable citations, complete source metadata and DOI links (a DOI, or digital object identifier, is a persistent identifier for an article).

You can follow a DOI link to the paper and confirm that the claim is backed by sourced research, which helps your AI-assisted work meet professional research standards. The Beta draws on Wiley content only, and it needs a Wiley subscription that allows AI access.